**Final message of the `primes.py` text editor example**

The final message in an example repair with the Claude API text editor tool comes from `claude-opus-5-6` after its `str_replace` edit succeeds. It locates the bug in the `get_primes` function at line 19 and shows the change.

From:

```python
for num in range(2, limit + 1)
```

To:

```python
for num in range(2, limit + 1):
```

It then explains that Python requires a colon at the end of statements that start a new code block, and raises a syntax error when the colon is absent.